**Q: Our org webhook endpoint on the Claude API shows `"state": "disabled"` with something in `disabled_reason`. How do I turn it back on, and will I get the backlog?**

Update the endpoint with `POST /v1/organizations/webhooks/{webhook_endpoint_id}` and this body:

```json
{"state": "enabled"}
```

That one change resumes deliveries and clears `disabled_reason`, so you don't reset that field yourself. There is no backlog, though. Events that happened while the endpoint was disabled are never delivered, even after you enable it again.

As with every request to this beta API, send `anthropic-beta: webhooks-2026-10-07` or you'll get `404`. Anthropic enables organization webhook endpoints for each organization, and they are unavailable to organizations with HIPAA readiness enabled.